Getting a warning before a product sells out depends on knowing each item's rate of sale. Claude can follow that rate, raise the warning ahead of time, and prepare reorder drafts, working by default with Shopify, Square, NetSuite, Intuit QuickBooks and Google Calendar. These three jobs belong to the inventory-planner skill, which comes with the Small Business plugin for Claude on Pro, Max, Ultra, Team and Enterprise plans, on the web or in the desktop app.